**`fetch_real_deck.py` and `make_analyst_docx.py`**

The knowledge-wiki quickstart in anthropics/claude-quickstarts has two optional scripts that run after `fetch_data_room.py`, the script that fetches the main corpus:

```bash
python3 fetch_real_deck.py
python3 make_analyst_docx.py
```

`fetch_real_deck.py` fetches 6 slides of a real board deck, about 1 MB. `make_analyst_docx.py` regenerates the Word note that already ships in `example_data/`. Later, the notebook's normalize step adds two synthetic files to the corpus, along with the deck if it was fetched.